# Review: a draft runbook for a Claude Tag gateway

These comments correct a team's draft runbook for its Claude Tag gateway, the service that checks Claude's identity token and forwards requests to internal APIs. Registration, bundle and removal actions are in the **Gateways** section of the **Federated agent access** page.

**Draft: "We can't register until the gateway is public."**
There is an option for a gateway not yet reachable from the internet. Choose **Skip the check**, enter a **Reason for skipping**, and click **Connect without the check**. The **Connection check** column will read **Skipped**, not **Passed**, with the reason under **Details**.

**Draft: "Re-enter the address later to turn Skipped into Passed and add a bundle."**
Re-entering a registered address reruns the check unless it is skipped, counts toward the check limit, and doesn't alter the stored result. For the bundle step, click **Add to bundle** or **Add to another bundle** in the gateway's row instead.

**Draft: "A note that the gateway is already in a bundle means failure."**
It doesn't. Gateways may sit in multiple access bundles and apply wherever those bundles do, and the **Access bundle** list shows only the remaining ones. To reach more channels, you can also apply a bundle that already holds the gateway.

**Draft: "Once bundled, Claude finds the gateway itself."**
Claude has to be told. Add a line to the scope's custom instructions:

```text
Internal APIs are behind https://gateway.example.com. Call GET /list-services there to see what is available.
```

Anthropic's sample gateway provides that route, and pointing to an OpenAPI document works too.

**Draft: "Removal invalidates all tokens."**
After **Remove** and then **Remove gateway**, Claude stops using the gateway right away, but earlier tokens stay valid until they expire, within 10 minutes.